Judging cost from token counts alone gives too low a picture in Claude for Government. The reason is prompt caching: input stored or reused through it is not part of the input token figure on the Analytics page. The number that does account for cached input is estimated spend, which the page displays in its self-managed view.